Two colleagues at a surf-forecast writing service disagree over coffee. One thinks Anthropic will accept their bucket instantly, and the other has blocked out the rest of the week.

Neither estimate matches Enterprise Frontier Safeguards (EFS), the beta (Preview on Google Cloud) that stores retained Claude prompts and responses in a platform's own Cloud Storage bucket. After buckets and keys are saved through the data controls API, Anthropic checks each one, which usually takes about half an hour. Progress shows up when you retrieve the settings for the project that calls Claude, here with the Python SDK:

```python
project_number = "123456789012"

client = anthropic.Anthropic()

controls = client.beta.organization.providers.google.projects.data_controls.retrieve(
    project_number
)

print(controls)
```

Keep retrieving until each bucket and key has the status `active`. If a check fails, the response names the problem; fix it and save the settings again with `data_controls.update`.